**Q: Could I write a helper that turns a display name like "Sonnet 4.6" into a Claude model ID by lowercasing it and fixing the punctuation?**

You have spotted a real pattern: the dot in a version number is written as a hyphen. Opus 4.8 is `claude-opus-4-8`, Sonnet 4.6 is `claude-sonnet-4-6`, Haiku 4.5 is `claude-haiku-4-5`, and Fable 5.1 is `claude-fable-5-1`. Still, don't generate IDs from it. Only exact IDs from the Claude model catalog should be used, and a guessed or constructed ID that turns out wrong causes an API error. Keep a fixed table of catalog IDs, or ask the Models API for the real ones. With the Python SDK:

```python
for m in client.models.list():
    print(m.display_name, m.id)
```

Iterating the page object directly paginates automatically, and each entry pairs a display name with its exact ID.